Before a meeting with his bank, the owner of a print shop wants to know what share of sales comes from his largest customers. Several of them have multiple jobs filed under one parent account.

The QuickBooks sales-by-customer summary lists such a parent twice, as a summary row and as a total row with the same figure. To avoid double-counting, the report-builder skill in Anthropic's small-business plugin tells Claude to filter first:

1. Drop the rows whose metadata type marks them as a total.
2. Keep the parent summary row, which is the real one.
3. Only then rank, sum or compute concentration.

The filter applies to all three calculations. The skill states the consequence of skipping it directly: "Concentration built on unfiltered rows is wrong every time, not occasionally."